`stop_reason` is the field of a Claude API response that reports why the model stopped generating. It takes one of seven values: `end_turn`, `max_tokens`, `stop_sequence`, `tool_use`, `pause_turn`, `refusal` or `schema_enforcement_failed`. Python SDK code reads it as `response.stop_reason` on the object returned by a messages call, and can branch on the value to decide what happens next.